**A 400 after reusing Claude Sonnet 5.5 thinking settings on another model**

A request that worked on Claude Sonnet 5.5 with up-front thinking off will fail once the model changes and the thinking setting stays. The Claude API responds with HTTP 400, type `invalid_request_error`, opening with `"thinking.type.between_tools" is not supported for this model.` The setting at fault is `thinking: {"type": "between_tools"}`, which no model besides Claude Sonnet 5.5 takes. Either delete the `thinking` field or swap in a type supported by the new model.